Anyone who wants to see advanced planning and coding done in the Cursor AI code editor with Claude Opus 4 can find live demonstrations of both in a webinar on claude.com. Those demos are listed among the things that viewers will learn from the session, which is offered on demand under the title "How Cursor is pioneering new coding frontiers with Claude Opus 4."